The `sub` claim of a JWT-SVID, the signed JSON Web Token that represents a SPIFFE workload, contains the workload's SPIFFE ID. This ID is a stable URI of the form `spiffe://<trust-domain>/<path>`. The JWT-SVID spec defines `sub` this way, so it holds for SPIRE and for other implementations alike. When federating with the Claude API through Workload Identity Federation, you write the Anthropic federation rule to match that SPIFFE ID.